**Q: When Claude Code slips up, how do I decide whether to just correct it in the chat or write it down somewhere permanent?**

Count the occurrences. A useful working rule is that when Claude makes the same mistake twice, the correction goes into CLAUDE.md, the project context file that Claude reads at the start of every session.

Suppose Claude bumps dependency versions on two occasions in a repo where another team owns them. After the second time, add a line like this:

```markdown
## Things Claude gets wrong
- Do not bump dependency versions; the platform team owns them.
```

With CLAUDE.md checked into Git at the repo root, the correction is reviewed like code and shared with the whole team.